Once a month, the CI system at a concert-venue booking platform receives a fresh token for the seating service that the platform's agent calls. Terraform never notices the new value, so the team has taken to destroying and recreating the vault credential each time.

A one-line edit does the job. In the Anthropic Terraform provider (in beta), `token_wo` on an `anthropic_beta_vault_credential` is a write-only argument: Terraform sends it to the API but never stores it in state or plans. Terraform can't detect when a write-only value changes, and the API never returns secrets.

For this purpose, each write-only argument has a companion `_wo_version` argument, and for `token_wo` it is `token_wo_version`. Changing the companion sends the new value. The monthly routine becomes: supply the rotated token through its `ephemeral = true` variable, change `token_wo_version`, and apply.